The payoff of a message thread on the Claude API depends on how much it leaves out of the upload. With a thread, calls after a conversation's first send only new messages. That matters when the omitted part is heavy: a long accumulated prompt, large payloads, or a slow uplink. Where prompts are short, expect the measurement to come back as "can't tell".